"Agent Training" is the fourth best practice in the Form Completion Assistant use case of the partner-built Zoom plugin (anthropics/knowledge-work-plugins). It says that support agents who guide customers through forms by co-browsing should be trained on four topics: which fields are masked (hidden from them) and which are visible, how to use annotation tools effectively, when to suggest breaks for complex forms, and privacy compliance requirements.